**Q: A colleague mentioned turning on "strict" for our Claude tools in the Anthropic Java SDK project. What does that mode actually do?**

Strict mode belongs to Claude's tool use feature, the one where you define tools with JSON schemas and the model can respond with instructions and parameters for calling them. In "strict" mode, the JSON that the model outputs follows the JSON schema you provide in the input parameters.

Suppose your schema describes a weather tool with a location and a temperature unit. Strict mode makes the model's JSON output follow that schema. That matters in a Java application where the tool's JSON parameters get parsed into an instance of one of your classes.